**`API_TIMEOUT_MS` covers more than upstream latency**

`API_TIMEOUT_MS`, Claude Code's request timeout, has to account for delays inside a Claude apps gateway as well as the upstream's own response time. Start from the upstream's time and add two allowances. One is any wait for a free slot, which happens when a gateway replica is at its limit of concurrent upstream requests. The other is the wait on a down upstream before failover to another one. Finally, check that the value also exceeds the longest non-streaming request.